When the scheduled repository reviewer from the Claude Cookbook tries to read a file outside its repository, the call comes back as a tool error. That happens because the Python Claude Agent SDK options pre-approve `Read` only for the repository path and `permission_mode="dontAsk"` denies whatever is not pre-approved. Searches get no such limit from their grants, since listing `Glob` and `Grep` without a path approves each tool entirely. What keeps them inside is `deny_reads_outside_repo`, the recipe's PreToolUse hook that denies paths resolving elsewhere.

```python
allowed_tools=[f"Read(/{repo}/**)", "Glob", "Grep"],
hooks={
    "PreToolUse": [
        HookMatcher(matcher="Read|Grep|Glob", hooks=[deny_reads_outside_repo(repo)])
    ]
},
```